The one-time bootstrap consent prompt in third-party (3P) deployments of Claude Desktop was extended in v1.26832.0 (2026-08-06) to the settings that decide where users sign in for inference. It took in the Azure AI Foundry Entra tenant and client, Bedrock IAM Identity Center, the Vertex OAuth client and workforce identity, and gateway OIDC. An administrator accepts these for everyone in advance by setting `trustBootstrapDelivery` to `true` in the device-management profile.